**What the Claude API reports after a file is deleted**

After deleting a file, the Claude API tells the caller which file was removed and what kind of deletion took place. The removed file's ID comes back as a string in `id`. The kind of deleted object comes back in `type`, an optional field whose only value for file deletion, and whose default, is `"file_deleted"`. Together these two fields make up the return value of the Delete File endpoint (`DELETE /v1/files/{file_id}`), an object named `DeletedFile`.